**We log the final outcome of every workflow run. Does it matter for that log whether we archive or delete the session?**

It matters if a run is still open. In Claude Managed Agents (beta), an archive that the server accepts ends each open dynamic workflow run (a multi-thread job the agent started) with `result.type: "stopped"`. The run's `workflow_run.status_ended`, and the `phase_ended` of any phase that was still open, won't come through on the stream after the archive. You can still get them by listing the session's events.

An accepted delete leaves you no such record: no `workflow_run` event reports the end of the session's runs. The server might also refuse either request with a 400 while a run is open.